Reminders are exclusively available on Claude for iOS. As a result, Claude can't create or manage reminders on Android. The limitation is specific to reminders: Claude on Android can still set alarms through the device's Clock app, start timers, and create calendar events after requesting calendar access if it is not already granted.